Apprentices at a trade school keep mixing up how the parts of a pin-tumbler door lock move when a key goes in. The developer of the school's learning site has only flat photos and no budget for an animator.

Claude Opus 5.6 suits this on two counts. It can reason about how physical parts fit and work together, which matters for a mechanism where springs, pins, and a rotating plug depend on one another. It can also build 3D scenes, simulations, and animated explainers, and it does so by writing code.

The developer describes the lock's parts in the prompt and asks Claude Opus 5.6 for code that animates the key sliding in and the pins lifting. What comes back is code to run on the site. A follow-up could ask for a simulation in which apprentices try a wrong key.